`java not found` is an Agent Battle setup error that the `/cwc-setup` playbook (anthropics/cwc-workshops) fixes by installing OpenJDK 21 and re-running setup.

macOS:

```bash
brew install openjdk@21 && sudo ln -sfn $(brew --prefix openjdk@21)/libexec/openjdk.jdk /Library/Java/JavaVirtualMachines/
```

Linux:

```bash
sudo apt install openjdk-21-jdk
```

Two related messages can appear in `/tmp/mc-server.log` when the server fails. `Unsupported class file` means Java is too old and version 17+ must be installed. `Address already in use` means a stale Java process is holding port 25565.